A QA engineer wants to try the project in anthropics/claude-quickstarts that gives Claude an environment and tools for controlling a desktop computer. He has cloned the repository and needs to know how to prepare his machine and produce a container image from the code.

That project is the Computer-Use Demo, and the repository's CLAUDE.md development guide lists a command for each job. The environment is set up by running a script:

```bash
./setup.sh
```

The Docker image is then built from the current directory:

```bash
docker build . -t computer-use-demo:local
```

The `-t` flag names the image `computer-use-demo:local`, which is the same name that the guide's `docker run` command uses when it starts the container.